A golf course's tee-time assistant first used an open test server from its reservations vendor. The production server is protected and expects an OAuth access token, so the developer considers building a small proxy just to attach it.

The proxy is unnecessary. The MCP connector, a beta Messages API feature that connects Claude to remote Model Context Protocol (MCP) servers, supports OAuth Bearer tokens for authenticated servers. The token is a string placed in `authorization_token`, inside that server's definition in the `mcp_servers` array:

```json
{
  "type": "url",
  "url": "https://teetimes.example.com/sse",
  "name": "tee-times",
  "authorization_token": "YOUR_TOKEN"
}
```

The field is optional. For the open test server, which asks for no token, the definition keeps only `type`, `url` and `name`. In both cases an `mcp_toolset` entry in `tools` must reference the server's name.